The clinical trial protocol template in the clinical-trial-protocol skill of Anthropic's anthropics/healthcare repository states its goal in its preface. It aims to assist investigators in writing a comprehensive clinical trial protocol that meets the standard outlined in the International Conference on Harmonisation (ICH) Guidance for Industry, E6 Good Clinical Practice: Consolidated Guidance, abbreviated ICH-E6.